# Code review: a script that creates a `wag` credential with the `ant` CLI

This script provisions a workload authorization grant (WAG) credential, which lets an agent in Claude Managed Agents call an OAuth-protected MCP server as itself. WAG is in beta on the Claude API and is enabled by request.

```bash
# Plan: run this with an Admin API key.
# TODO: add scope later by editing the credential.
# TODO: pass auth through standard input.
ant beta:vaults:credentials create \
  --vault-id vlt_011CZkZDLs7fYzm1hXNPeRjv \
  --display-name Tickets \
  --auth '{type: wag, mcp_server_url: "https://mcp.example.com/mcp"}'
```

**The Admin API key won't work.** Admin API keys aren't supported for this. Use CLI sign-in, Workload Identity Federation, or a Developer API key. Permission to create vaults and credentials comes from the `developer` organization role in the Default Workspace and from the Workspace Developer role in any other workspace.

**The first TODO can't be done.** On a `wag` credential, `mcp_server_url`, `scope`, and `aud_tenant` are immutable, so adding a scope later means replacing the credential. Also check that `mcp_server_url` is the `https` URL declared on the agent.

**Decide on `scope` now.** The field is optional and holds space-separated OAuth scopes. Without it, the authorization server either applies its default scope or refuses the request. With it, the authorization server still determines which scopes to grant.

**Drop the second TODO.** Some `ant` releases silently discard `scope` when it arrives through standard input, so keep the `--auth` flag.

Revised command:

```bash
ant beta:vaults:credentials create \
  --vault-id vlt_011CZkZDLs7fYzm1hXNPeRjv \
  --display-name Tickets \
  --auth '{type: wag, mcp_server_url: "https://mcp.example.com/mcp", scope: "tickets:read"}'
```